To get a demo working, a contractor on a wedding-venue booking product let the agent server use an administrator login that can read every secret the company owns. Now the team wants something narrower for its self-hosted Claude Managed Agents server.

Give the server one identity for its secret manager, and confine that identity to the server's prefix, the name prefix set in the `secret_store` section of the settings file. The release archive's `iam/` directory holds a file for each manager:

- AWS Secrets Manager: `aws-secrets-manager-policy.json`
- Google Cloud Secret Manager: `gcp-secret-manager-role.yaml`
- Azure Key Vault: `azure-key-vault-role.json`
- HashiCorp Vault: `hashicorp-vault-policy.hcl`

Azure is the exception to prefix confinement. A role there covers a whole key vault, so the deployment needs a key vault of its own. Note also that the one identity reads the entire prefix, so groups that must not reach each other's credentials need separate deployments.